**A job that looks busy while doing nothing visible**

Lucia, a release manager, asked a Claude Code background session to fix a build and wait for CI. Her monitoring script has called it active for twenty minutes, yet nothing seems to be happening.

Her script reads the `state` field from `claude agents --json`, the scriptable output of agent view (research preview). `working` covers two cases: a turn is running, or the session is between steps of work it drives on its own, such as a `/loop` iteration or a wait on CI. To learn whether the process is `busy` right now, she reads the separate `status` field.

```bash
claude agents --json --all | jq '.[] | {id, state, status}'
```

An actual end would look different. `failed` means the task ended with an error, and `stopped` means the session was stopped.